Knowing when to call an MCP tool, when to pick another, and what failures look like is part of the tool's documentation in the mcp-builder skill from anthropics/skills. "Use when" lines turn a request like "Search for John's account" into `query="john"`, while "Don't use when" lines redirect to `example_create_user` or `example_get_user`. Failure cases are listed like this:

```
- Input validation errors are handled by Pydantic model
- Returns "Error: Rate limit exceeded" if too many requests (429 status)
- Returns "Error: Invalid API authentication" if API key is invalid (401 status)
- Returns formatted list of results or "No users found matching 'query'"
```

The skill's Python guide places these under Examples and Error Handling in its `search_users` docstring.